**Q: I want Claude to turn plain-English questions into SQL. Does Anthropic have a worked example for that?**

Yes. Anthropic's claude-cookbooks repository on GitHub has a cookbook called Text-to-SQL with Claude, in the folder `capabilities/text_to_sql`. It teaches how to generate complex SQL queries from natural language, and it uses three approaches to get there: prompting techniques, self-improvement and RAG (retrieval-augmented generation).

The folder has three parts. The notebook `guide.ipynb` is the main tutorial. The `data/` folder holds data files for examples and testing. The `evaluation/` folder holds evaluation scripts that use Promptfoo, and the instructions for running them are in `evaluation/README.md`.